An unpaid hosting bill took a beekeeping-advice app's monitoring server offline for four days. Once it was back, the developer expected the backlog of Claude traces to flow in, and it never did.

The Claude API disables an OpenTelemetry destination (a registered OTLP endpoint that receives spans for model requests and tool uses) in two situations. One is when all deliveries fail for 24 hours, as happened here. The other is when the endpoint sends a `3xx` redirect.

No backlog builds up in that state. The API drops the spans for a disabled destination, and enabling it again doesn't cause them to be sent. Export also stays off until someone acts: fix the cause, open the destination at https://platform.claude.com/settings/opentelemetry with the **Workspace** filter on **All**, check it with **Send test**, and click **Enable**.